# Code review: adding an LLM gateway to a Claude Code provider list

**Context.** A platform team deploys this `managed-settings.json` to its developers' machines for Claude Code:

```json
{
  "forceLoginMethod": "claudeai",
  "forceLoginOrgUUID": ["xxxxxxxx-xxxx-xxxx-xxxx-xxxxxxxxxxxx"],
  "allowedProviders": ["anthropic", "bedrock"]
}
```

**Proposed change.** The author wants developers to be able to use the company's LLM gateway and edits one line:

```json
  "allowedProviders": ["anthropic", "bedrock", "customEndpoint"]
```

**Comment 1: the value is right.** `allowedProviders` names the services through which a managed machine may reach Claude, and `"customEndpoint"` is the entry for an LLM gateway or proxy. The original file admits developers signed in to the listed claude.ai organization and developers configured for Amazon Bedrock. Anyone set up for a different provider is refused when the session starts, and a running session that moves to one is refused on the next request it sends.

**Comment 2: the change is incomplete.** Allowing a gateway takes two steps. Besides listing `"customEndpoint"`, the gateway's URL has to be set in the managed `env` block of the same managed source that holds the list. The diff has no such `env` entry, so please add it to this file.

**Comment 3: leave the login keys as a separate decision.** `forceLoginMethod` and `forceLoginOrgUUID` control which account a session uses when it talks to Anthropic. The provider list complements them and doesn't take over that job.

**Comment 4: check client versions.** `allowedProviders` requires Claude Code v2.1.285 or later. Confirm the developers' machines run at least that version before relying on the list.

**Verdict.** Changes requested: add the gateway URL to the managed `env` block.